**Filling in `scope` on my Claude PAR request. Our tool calls Claude when a customer tells it to, and they should be charged. What are the valid strings?**

Two strings fit, in the pushed authorization request (PAR) of Claude Platform OAuth:

- `billing:attribution`
- `billing:attribution offline_access`

`billing:attribution` creates a connection that lets your app bill the customer's Claude organization for the Claude API requests that the customer directs you to make. Adding `offline_access` also gives your app a refresh token. You may come across `org:billing_attribution` in older code. That scope is deprecated, and `billing:attribution` is its replacement. Keep in mind that Claude Platform OAuth is a Beta Service: parameters can change, and it might not be suitable for production use.